A six-person team at a fintech startup has more work than hands, and its lead, Devon, wants to get more shipped without adding layers of coordination. He lists the kinds of help he needs and compares them with what Anthropic says Claude offers.

Anthropic's coding solutions page covers this under the heading "Scale coding impact, not overhead." It names four uses of Claude:

- writing, testing and debugging complex software
- analyzing codebases with expert-level reasoning via GitHub integration
- delegating development tasks through computer use
- fast-tracking smarter engineering decisions in a shared workspace

Three of the four are tied to a named means. Codebase analysis goes through the GitHub integration, delegation goes through computer use, and decision-making happens in the shared workspace. Devon maps his backlog against those four categories, noting that they are Anthropic's description of the product.